A novel-editing workspace keeps an author's whole manuscript in a long conversation with `claude-opus-5-5` on the Claude API, using prompt caching so that repeated content is read from a cache. One turn is declined, and the developer's code resends the conversation to Claude Opus 4.8. He expected the manuscript to be cached already, yet the retry writes it again.

This follows from how caches are scoped. A Claude prompt cache belongs to one model. The fallback model, meaning the one that takes over a refused request, cannot read the refusing model's cache, so the retry writes the conversation to its own.

He should budget for that write on any switch. To reduce it, he can redeem fallback credit, which bills the already-cached part at the read price, by sending the token from the refusal with his retry.